A Claude Cowork skill, the reusable folder that teaches Claude one kind of work, can use any combination of instructions, assets, references and scripts. Some skills consist only of a `SKILL.md` file with instructions, which is perfectly fine for some processes. Others pair `SKILL.md` with a brand asset folder, and others contain all four kinds of files. The mix should follow the work, so a skill includes what it needs and nothing more.